**Who can run Claude Code cloud sessions**

Subscribers on Pro, Max, Ultra, or Team plans can start Claude Code cloud sessions. Enterprise has an extra condition: the individual user needs a seat that includes Claude Code. Anyone who meets one of these conditions has sessions that run inside a cloud environment, the Claude Code feature that holds a session's network, variable, and setup configuration.